**How do I sort a Jira search and mix several conditions in one query?**

Sorting in JQL, Jira's query language, is written `ORDER BY <field> [ASC|DESC], <field> ...`, so you can name more than one field, separated by commas, and the direction keyword is optional. Conditions are combined with `AND`, `OR` and `NOT`, and parentheses group them. The JQL reference in the jira-api skill of Anthropic's claude-tag-plugins repository gives both rules. Here they are together, with `PROJ` as a placeholder project key:

```
project = PROJ AND (assignee = currentUser() OR assignee IS EMPTY) ORDER BY priority DESC, created ASC
```